**Where does Claude Code physically store the MCP servers I add? I want to know what belongs in git.**

Claude Code keeps Model Context Protocol (MCP) server definitions in two files, and the server's scope determines which:

| Scope | Location | Who has it |
| :- | :- | :- |
| `local` | `~/.claude.json`, under the current project's entry | Only you, only this project |
| `user` | `~/.claude.json`, under the top-level `mcpServers` key | Only you, all projects |
| `project` | `.mcp.json` in the project root | Everyone who clones the project |

For git, `.mcp.json` is the file to commit when you share a server with a team. You don't need to edit either file directly, because `claude mcp add` writes them for you, but knowing the locations helps with debugging and version control.